An online auction house uses a library check that passes when its URL appears anywhere in a token's audience list. A teammate also filled in the MCP server's address as the expected audience.

Both settings are wrong for workload authorization grants, the JWTs that Anthropic sends on behalf of agents in Claude Managed Agents (beta, available by request). The `aud` claim must be exactly the issuer URL of the auction house's own authorization server, meaning the URL that identifies that server. It may be a plain string or the sole item of an array:

```json
{ "aud": ["https://auth.example.com"] }
```

An array containing additional entries fails the check. The MCP server is named separately, in the request's `resource` parameter. The JWT's `typ` header needs verifying too, and its required value is `oauth-wag+jwt`.